Listeners in Aisha's online music club complain that the clips her Windows app plays into Zoom Video SDK sessions stutter. Her loop sends each chunk and then waits a fixed amount, whatever the work took.

The Zoom plugin's Send Raw Audio example, in Anthropic's knowledge-work-plugins repository, names inconsistent send timing as the cause of choppy audio. Its `VirtualMic` send loop records `std::chrono::steady_clock::now()` at the start of each 20 ms chunk, then sleeps for 20 ms minus the time already spent, and only when that remainder is positive:

```cpp
auto chunkInterval = std::chrono::milliseconds(20);
auto startTime = std::chrono::steady_clock::now();
// ... send chunk ...
auto elapsed = std::chrono::steady_clock::now() - startTime;
auto sleepTime = chunkInterval - elapsed;
if (sleepTime.count() > 0) {
    std::this_thread::sleep_for(sleepTime);
}
```

A chunk that takes 20 ms or longer gets no sleep, and the next one starts at once.